**`tool_result` and `toolResult`: call it on the right instance**

`tool_result` (Python SDK) and `toolResult` (TypeScript SDK) are what a hand-written loop uses to answer Claude's calls to the beta browser and computer toolsets. With both toolsets in one request, the loop holds two instances, so it must choose between them for every call. The correct one is the instance whose `toolset_name`, spelled `toolsetName` in TypeScript, equals the `toolset_name` carried by the call, which is `browser` or `computer`.